The `termination-review` skill in Anthropic's employment-legal plugin has Claude consider three further limits on a release, separately from the federal OWBPA rules for employees 40 or over. The first is state-specific waiver restrictions, since some states limit what can be released or require specific language. The second is federal or state restrictions on non-disclosure or non-disparagement clauses relating to sexual harassment, discrimination or other protected categories. The third is separation-agreement rules on NLRA-protected activity.